A retailer in São Paulo who closes many sales over the phone hears about a Chilean company automating chats across the region. He wonders whether it has plans for his country and for calls, not just text messages.

At the time of its Claude Platform case study, Vambe, which builds Claude-powered conversational AI for mid-sized Latin American businesses, had Brazil, Latin America's largest market, as its immediate focus. Beyond geographic expansion, the company was exploring three areas: predictive customer insights, voice interactions for phone-based sales, and agentic workflows that coordinate both customer-facing and internal operations. These were described as areas under exploration, while the existing platform automated sales conversations on WhatsApp and Instagram.